**Q: My Windows app can't get into a Zoom Video SDK session and keeps reporting 3001. I've restarted everything twice. What should I actually be checking?**

Check your token and your session name. Error 3001 is `Session_Join_Failed`, and the "Common Issues" guide in the Zoom plugin for Claude gives its cause as an invalid JWT token or session name. It lists three checks. First, verify that the JWT is valid and has not expired. Second, confirm that the session name you are joining matches the token. Third, make sure the token has the correct role, either host or attendee.